At a travel-booking company, several admins can edit Claude Platform settings directly, although the setup is meant to live in code managed by the Anthropic Terraform provider (`anthropics/anthropic`). The platform team tends to discover those edits weeks later, in the middle of an unrelated release.

Changes made outside Terraform are called drift, and scheduled plans catch them. Run both of these commands on the same schedule:

```bash
terraform plan
terraform plan -refresh-only
```

The scheduled `terraform plan` is the basic drift check. The `-refresh-only` run covers a specific case: it shows a federation rule that someone enabled in another workspace, but only if no `terraform apply` has run since the change. A recurring CI job that runs both commands brings outside edits to the team's attention without waiting for a release.